**How history is carried versus what the model is told**

Changing only the way a conversation is carried between Claude API requests leaves behavior intact, which covers most repairs for invalidated `thinking` blocks. Fewer reminders or a file moved out of `system` alter what Claude is told or trusts, and a new compaction scheme or thinking dropped at a boundary can shift behavior too. Those three categories need an eval, although safety fixes proceed without waiting. A project lacking an eval can still count dropped blocks and propose edit-removing fixes in its preserved-thinking migration.